**Can I execute whatever strict tool calls survive an early stop?**

*If Claude's response ends early but still contains a call to a `strict: true` tool, the schema was enforced, so running it seems fine.*

Don't run it. With strict tool use on the Claude API, run tools only when the stop reason is `tool_use`. An early stop can distort the calls in two ways.

First, calls can be missing. A strict call that doesn't match its schema is left out, together with the calls after it. If you're streaming, its block can stay open.

Second, a call can be present but cut off. At a stop sequence, a refusal or the context window limit, the response can keep a cut-off call as long as it matches the schema, and a value inside it can be incomplete.